Faster attacks call for updates to a security program, including its service-level agreements (SLAs) and the incentives that encourage teams to scan for vulnerabilities. How to make those updates was one of three learning points that Anthropic announced for a briefing for security leaders dated Nov 5, 2026. That briefing was the webinar "The State of Cybersecurity: What Frontier AI Changes for Security Leaders."